**Text of the Scope and Documentation rules against overengineering**

Scope and Documentation are the first two rules in the sample prompt Anthropic offers for curbing overengineering in Claude Opus 4.5 and Claude Opus 4.6. Scope limits Claude to the requested work, while Documentation keeps annotations off untouched code and reserves comments for logic that isn't obvious:

```text
- Scope: Don't add features, refactor code, or make "improvements" beyond what was
asked. A bug fix doesn't need surrounding code cleaned up. A simple feature doesn't need
extra configurability.

- Documentation: Don't add docstrings, comments, or type annotations to code you didn't
change. Only add comments where the logic isn't self-evident.
```